**Q: Nobody remembers why a certain paragraph is in our Claude API prompt, and everyone is afraid to delete it. Do we need a big experiment?**

Two eval cells are enough, and the test is cheap. A cell is one configuration run on your eval. Run the cleaned opener (the tidied start of the prompt) alone, then the cleaned opener plus the suspect paragraph, and compare cost and your quality gate, the score you hold fixed. This ablation settles whether the paragraph is load-bearing.

For a forced-reasoning ritual, a measured ablation of this kind put the two cells within 2% on cost with an exact tie on the held quality gate. The ritual was dead weight at the scale the test could detect. A partial-credit diagnostic did move, so state the verdict relative to your gate metric.